Switching back is the way to make older files reachable again when they return `500` after a store change on a self-hosted Claude Managed Agents server. Take a single-host deployment that begins by keeping file contents on a local path and later adopts a bucket. The files stored before the move stay on that path, and they fail with a `500` error for as long as the bucket is the active store. This is how the preview Files API treats an earlier directory.